**Why did my compaction call not answer the user's last question?**

*My history ended with a user question. I sent it to the Claude API with `compaction` set, and got no answer and no thinking. Bug?*

That is the expected result. An on-demand compaction request (beta header `compact-2026-09-04`) makes a single summarizing pass over all the messages you sent, the final user question included. What returns is the `compaction` block, meaning the signed summary, with nothing beside it: no reply and no thinking appear in the response. You can recognize this outcome from `stop_reason`, which is `"compaction"`. In Python, `response.stop_reason` gives you that value. To get a reply, continue the conversation in a later request that starts with the block.